An old laptop under a desk runs the overnight job that starts pull-request review for a ski-resort booking site. The team wants the schedule and the opening instruction in the repository instead.

A deployment file for `ant apply` (`ant` CLI 1.30.0 or later) holds both. It is a Markdown file in `deployments/`, where the frontmatter is the request body and the prose becomes the message that starts each session:

```markdown
---
name: Nightly review
agent: ../agents/reviewer.md
environment_id: ../environments/cloud.yaml
resources:
  - path: ../memory_stores/review-notes.yaml
    access: read_write
schedule:
  type: cron
  expression: "0 3 * * *"
  timezone: America/Los_Angeles
---

Review any open pull requests. Start with the oldest.
```

The paths stand in for real resources. `agent` is sent to the Claude API as `{type: agent, id, version}`, and `environment_id` is sent as the environment's ID. The memory store is attached by `path` with `access: read_write`.